A freelance web designer likes a clean setup, so a file called `installed_plugins.set-aside.<date>.<hash>.json` bothers her, as does the note about removed install records that `claude plugin list` prints every time. She wonders whether to merge its contents back into `installed_plugins.json`.

She can leave it alone. Claude Code creates these copies when plugin install records sit under keys that aren't valid plugin ids, which makes them unusable by any version. The note itself ends with `Nothing needs doing about these copies.`

Claude Code never reads the `.set-aside` copies back, and they age out on the schedule of its `cleanupPeriodDays` setting. The note repeats only because `claude plugin list` prints it for as long as a copy sits beside `installed_plugins.json`. The remaining records in `installed_plugins.json` load as usual.